# Questions and answers: deploying a fixed domain or ID for a Claude Enterprise MCP tunnel

These answers assume that you have edited the wrong value in your Helm values or Docker Compose `.env` but haven't deployed it. For a research preview tunnel in claude.ai, they apply only on release 3.0.0 or later.

**What determines the deployment steps?**
The origin of the server certificate does. Either you supplied it, or the setup component issued it. Setup is the component that stores the tunnel domain and ID at its first run. Follow only the steps for your certificate, and finish by testing the tunnel with a tool call.

**My install came from `kubectl apply`. Which case is that?**
Such an install always uses your own server certificate. Setup doesn't run for that certificate type, so the deployment has no setup step.

**The domain was right and only the ID was wrong. Can I leave the stored domain alone?**
No, not if setup issued your certificate. You still remove the stored domain and run setup.

**Does that run require a setup token?**
A valid setup token is needed only if you got one for the correct tunnel. If setup fails, correct the setup error and repeat the command or sync.

**How does Argo CD rerun setup?**
Start a full sync immediately after you remove the stored domain, with no `setup.force`. The `--set setup.force=true` flag belongs to the `helm upgrade` command that installs without Argo CD use.

**An Owner sees our CA fingerprint revoked on the correct tunnel. What now?**
If the fingerprint of this install's certificate authority (CA) appears as revoked under **Certificates**, replace the CA that setup created now. Write down the old fingerprint, because you need it later to compare fingerprints with the wrong tunnel's installs and to revoke credentials there.